**Talking through a wild idea inside a project**

Tomás, a product designer, keeps his app redesign in a Claude project. On his walk home he wants to talk aloud through a radical alternative, without Claude steering him back toward decisions the project has already settled.

Turning memory off for a single chat works the same way in projects as elsewhere. Each project has its own memory, and a project chat started with memory off uses neither that project memory nor Tomás's own memory. He starts a new chat in the project, opens the "+" menu and turns off "Memory."

Order matters for voice mode: he turns memory off first and then taps the voice button, since the setting can't be changed once the chat starts. The per-chat option is available on the web, Claude Desktop and the latest version of Claude Mobile.